**Following plugin scans and their exceptions**

Security engineer Mei-Ling hears in a hallway that a fellow admin waved through a Claude plugin version even though its automated check had raised concerns. She wants such exceptions to show up in her team's dashboard next to the checks themselves.

Two activity types in the Compliance API feed supply the data. `claude_plugin_security_scan_completed` is recorded when a security scan of a plugin completes and produces a verdict. `claude_plugin_security_scan_override_updated` is recorded when an administrator allows a plugin version despite its scan's verdict, and also when that allowance is revoked. Because the second type covers both directions, her dashboard should not treat every such event as a new exception.

```http
GET /v1/compliance/activities?activity_types[]=claude_plugin_security_scan_completed&activity_types[]=claude_plugin_security_scan_override_updated
```